`diligence-issue-extraction`, a skill in Anthropic's claude-for-legal corporate-legal plugin, warns that structuring a deal as an asset purchase does not guarantee the buyer avoids the seller's liabilities. According to the skill, three doctrines can transfer liability even in asset deals: "de facto merger," "mere continuation" and "product line." It describes this as the analysis that surprises buy-side clients who think they are buying assets clean.